A small accounting-software team borrowed a popular community base image for its invoice-parsing agent. Sessions complete without errors, and the developer takes that as a sign the image passed some check on Anthropic's side.

No such check happens. For self-hosted sandboxes in Claude Managed Agents (beta), Anthropic does not inspect the sandbox image or the runtime. It can't verify the build of the worker, the team's process that claims work and executes tools. If a tampered dependency entered the image, that supply-chain compromise would be undetectable from Anthropic's side.

Image quality and runtime hardening belong to the team, which has to vet the base image itself. The developer also drops unnecessary Linux capabilities, runs as a non-root user, and makes the root filesystem read-only. Restricting outbound traffic to required endpoints matters too, because a compromised tool execution without egress restrictions can reach arbitrary external hosts.